**Q: In VS Code, can Claude Code show how much of my plan I've used? Also, I thought forking and rewinding a session were only available to some people there.**

Both points were addressed in January 2026 releases of Claude Code for VS Code.

For plan usage, version 2.1.14 (January 20, 2026) added a `/usage` command in VS Code that displays your current plan usage:

```
/usage
```

On forking and rewinding, your information is outdated. Version 2.1.19 (January 23, 2026) enabled session forking and rewind functionality for all users in VS Code. If either feature seems to be missing for you, compare your installed version with those two release numbers.